**What can be tuned on Claude's browser toolset entry**

Beyond its `type`, the entry for the browser use tool in a Messages API request has three optional fields. Two of them are `cache_control` and `allowed_callers`; whatever rules the fields have in common with the computer use toolset are defined for client toolsets as a group. The third handles member-level choices, namely availability through `enabled` and tool search deferral through `defer_loading`, and it changes only the members you mention. That name-keyed object is `configs`.